The shared HTTP client behind a customer-support chatbot on Claude Platform on AWS already attaches `server-side-fallback-2026-07-01` to its requests. A new teammate is writing custom logic that resends refused tickets to a second model at lower cost, and she asks whether that header is the wrong one.

It works. The saving comes from fallback credit, a beta Messages API feature in which a refusal's token bills the retry as though the conversation had started on the second model. Four beta headers can turn it on, and one is enough:

- `fallback-credit-2026-07-01`
- `server-side-fallback-2026-07-01`
- `fallback-credit-2026-06-01`
- `server-side-fallback-2026-06-01`

That choice of four holds on the Claude API, Claude Platform on AWS, Claude Models on Google Cloud (Anthropic managed) and Microsoft Foundry. With the header on both requests, she puts the refusal's `fallback_credit_token` on the retry and leaves the `fallbacks` parameter unset, because a credit retry can't set it.